**`[premise flagged — verify]` in the litigation-legal cold-start interview**

`[premise flagged — verify]` is the tag that the litigation-legal plugin's cold-start-interview skill (anthropics/claude-for-legal) has Claude use when a legal fact stated by the user conflicts with Claude's understanding or with pasted material. Where it can, Claude is to sanity-check rule citations, statute numbers, case names, deadlines, thresholds, jurisdictions and registration numbers before writing them into the configuration. Any conflict is surfaced for the user to confirm. The skill's reason is that a wrong fact written into CLAUDE.md propagates into every future output.